An auction house uses Claude Opus 5 in two ways. During live sales it wants lot commentary as quickly as possible, and overnight it queues jobs that write very long catalogs. The team is weighing a move to a cloud provider and a move to a newer model.

Both moves affect features that it may depend on. Fast mode for Claude Opus 5 is offered on the Claude API only, so live commentary that uses it has to stay there.

Upgrading has its own cost. Claude Opus 5.6 and Claude Sonnet 5.6 have no fast mode unless the docs list it, so the team should confirm that listing before assuming support. Those two models also lack 300K batch output, and their max output is 128K. A catalog longer than that has to be split across several requests.